A small team runs a recipe-suggestion service whose repository still says `requires-python = ">=3.9"`, and they want the 1.x release of the `anthropic` Python SDK for their Claude calls. That release line requires Python 3.10 or newer, so the move from 0.x includes raising the interpreter floor.

The old floor tends to appear in several places: the `requires-python` line, the trove classifiers in the package metadata, a `3.9` entry in the CI matrix, tox or nox environments, and a `python:3.9` base image in the Dockerfile. The team should check each one.

```toml
requires-python = ">=3.10"
```

Dropping 3.9 is a decision for the project's owners. The floor bump and the CI matrix change are best proposed as their own separate edit, so that reviewers approve them knowingly.